**Q: Football field chart in the initiating-coverage skill: what does it show, and which colors?**

A valuation football field sets each method's low-to-high price range side by side as horizontal bars. The Task 3 workflow of the initiating-coverage skill in anthropics/financial-services specifies the color code: blue for DCF (discounted cash flow) analysis, green for trading comps and orange for precedent transactions. Two vertical lines act as reference points. A red dashed line marks the current price, and a black solid line marks the price target. In the workflow's illustrative chart, DCF runs from $42 to $51, trading comps from $64 to $78, and precedent transactions from $70 to $88.